To learn who created a Managed Agents agent on Amazon Bedrock, retrieve the agent with the beta Claude API request `GET /anthropic/v1/agents/{agent_id}` and look for the creator's identity in the body. The example response names an AWS IAM role, `ExampleRole`:

```json
{"arn": "arn:aws:iam::111122223333:role/ExampleRole", "role_id": "AROAEXAMPLEID", "type": "role_actor"}
```

The type `role_actor` accompanies the role's ARN and role ID. Get Agent (Amazon Bedrock) returns this object under the field `created_by`.